A design brief, an engineering ticket breakdown and a stakeholder pitch are follow-up artifacts that Claude is instructed to offer once a product requirements document (PRD) has been generated. At the same point it should check whether the user wants any part of the PRD adjusted and offer to expand particular parts. These instructions make up step 5 of the write-spec skill in Anthropic's product-management plugin.